A script that needs review findings in its response can run Claude Code non-interactively, through the `-p` flag or the Agent SDK, because Claude Code then waits for the local review to finish. That is one of three ways to get a foreground `/code-review`. Starting the command a second time before an earlier review has completed is another. The remaining option is `CLAUDE_CODE_DISABLE_BACKGROUND_TASKS` with the value `1`, though it affects more than reviews: other background task features are switched off as well.